**Recipe: a Python helper with an optional inference geo and a log line**

The Messages API accepts `inference_geo` on any `POST /v1/messages` call to a Claude 4.6 or later model. The parameter chooses where model inference runs for that one request. When it is absent, the workspace setting `default_inference_geo` applies. This helper for the Claude API Python SDK supports both paths.

```python
client = anthropic.Anthropic()

def ask(prompt, geo=None):
    options = {"inference_geo": geo} if geo else {}
    response = client.messages.create(
        model="claude-opus-5-6",
        max_tokens=1024,
        messages=[{"role": "user", "content": prompt}],
        **options,
    )
    print(f"Inference geo: {response.usage.inference_geo}")
    return response

ask("Draft a changelog entry.")            # workspace default
ask("Draft a changelog entry.", geo="us")  # US-only inference
```

The first call sends no `inference_geo`, so the workspace's fallback geo serves it. The second call expands to `inference_geo="us"` as a top-level argument of `client.messages.create`, which overrides the default for that request. The override works only if `"us"` is among the workspace's allowed geos. The default itself is always one of those allowed geos.

The log line reads from the response and not from the `geo` variable. The `usage` object reports where inference actually ran, which is the useful value when the caller left the choice to the workspace. After a US-only request, it looks like this:

```json
{
  "usage": {
    "input_tokens": 25,
    "output_tokens": 150,
    "inference_geo": "us"
  }
}
```